After moving outbound traffic behind a corporate proxy, a developer at a solar installer wants evidence that Anthropic still accepts the credentials of the tunnel serving its job-scheduling tools. So far he has been scrolling through logs and guessing which lines matter.

For an MCP tunnel in Claude Enterprise, the phrase to search for in the tunnel client's log is `relay authenticated`. The tunnel client is the stack component that holds the connection to Anthropic, and this line shows that Anthropic accepted the tunnel's connect token. On Docker Compose, he runs this in the deployment directory:

```bash
docker compose logs tunnel-client | grep -E "relay authenticated|at capacity"
```

The matching lines should list his route names, with no `at capacity` line. The message doesn't prove that the forward proxy is in use, since a directly connected client passes too. The tunnel client's `doctor` command shows the path.